An Owner or Primary Owner on a Claude Team or Enterprise plan can limit the approval choices members have for the Google Drive connector, the settings that determine whether Claude asks before changing files. On these two plans, Claude can also still ask before it makes a change, even when a tool's permission is **Always allow** or the permission mode is **Auto**.